When the Claude API returns a property that the Anthropic TypeScript SDK's types don't list, that property is still present on the object you receive. `@anthropic-ai/sdk` leaves extra response properties in place and performs no validation on them. Only the TypeScript compiler stands in the way of reading one. You can get past it by casting the response to the required type, or by using a `// @ts-expect-error` comment on the response object.